`client.Beta.Vaults.Credentials.Get` and `client.Beta.Vaults.Credentials.Update` are beta methods of the Anthropic Go SDK that address a single credential in a vault at /v1/vaults/{vault_id}/credentials/{credential_id}. `Get` retrieves it with an HTTP GET request, and `Update` changes it with an HTTP POST request. The return type is identical for the two methods: `*anthropic.BetaManagedAgentsCredential`, along with an `error`.

```go
client.Beta.Vaults.Credentials.Get(ctx context.Context, credentialID string, params anthropic.BetaVaultCredentialGetParams) (*anthropic.BetaManagedAgentsCredential, error)

client.Beta.Vaults.Credentials.Update(ctx context.Context, credentialID string, params anthropic.BetaVaultCredentialUpdateParams) (*anthropic.BetaManagedAgentsCredential, error)
```